At a game studio, the one person who remembered to kick off security scans went on leave, and two months of changes shipped unchecked. The producer wants coverage that doesn't depend on anyone's calendar.

Claude Security's continuous monitoring, which Anthropic announced on October 21, 2026, is built for this. Once repositories are connected to a project, Claude runs a deep baseline scan. After that it scans code changes regularly, based on their risk and complexity, so the list of findings stays close to the current state of the code. Anthropic explained that a scan captures one moment while code changes every day, and said teams had asked for coverage that stays current without anyone having to schedule it. The feature is in public beta for Claude Enterprise customers.